Which Claude models can reply straight away, skipping the thinking step? In the Haiku family, `claude-haiku-4-5-20251001` and `claude-haiku-5-5` can. Among Sonnet models, the list is `claude-sonnet-4-6`, `claude-sonnet-5` and `claude-sonnet-5-5`. Five Opus models qualify: `claude-opus-4-5-20251101`, `claude-opus-4-6`, `claude-opus-4-7`, `claude-opus-4-8` and `claude-opus-5`. These ten make up the supported list for the Claude Platform feature called turning off thinking, which is stable rather than beta.